**A list of exporters in `OTEL_METRICS_EXPORTER`**

`OTEL_METRICS_EXPORTER` chooses where Claude Code sends its OpenTelemetry metrics, and it accepts more than one exporter separated by commas. The value `console,otlp` sends metrics to the console exporter and over OTLP, the OpenTelemetry protocol, at the same time. The example below enables telemetry and selects `http/json` as the OTLP protocol; set these variables before running `claude`.

```bash
export CLAUDE_CODE_ENABLE_TELEMETRY=1
export OTEL_METRICS_EXPORTER=console,otlp
export OTEL_EXPORTER_OTLP_PROTOCOL=http/json
```